**Where can I use the Claude Messages API in stable form?**

*Our team has accounts on several clouds. I assumed the Messages API was only stable through Anthropic directly. True?*

No, the Messages API, which gives direct prompting access to Claude, has stable status on all of these platforms:

- Claude API
- Amazon Bedrock
- Amazon Bedrock (bedrock-runtime)
- Claude Platform on AWS
- Claude Models on Google Cloud (Anthropic managed)
- Claude Models on Google Cloud (Google managed)
- Microsoft Foundry

That gives you three stable options on the Amazon side, two on Google Cloud depending on whether Anthropic or Google manages the offering, one from Microsoft, and the Claude API itself.